**Decision guide: which activity type answers the question?**

The Claude Compliance API endpoint `GET /v1/compliance/activities` accepts an `activity_types[]` filter, which cannot be combined with `exclude_activity_types[]`. Start from the question and pick the type.

**Whose Smart Reports scope changed?** Use `claude_insights_resource_access_updated`. A member's delegated scope is the set of directory groups or directory attribute values on which they may run Smart Reports, the aggregate analyses of an organization's usage. The required `account_id` (for example "user_01HX...") identifies the affected member.

**Was a plugin installed or updated in someone's app?** Use `claude_plugin_downloaded`. It records that the archive of the version a member was served was downloaded to install or update the plugin in Claude in the browser, the Claude desktop app, Claude Code, or a cloud session. Expect `marketplace_id` and `plugin_id`. The `plugin_version_id` is unset for plugins that predate version records.

**Was an archive of a member's own plugin downloaded?** Use `claude_plugin_archive_accessed`. The plugin is member-owned and the archive contains that member's own files. The activity gives the owner in `owner_user_id`, the member's personal marketplace in `marketplace_id`, the plugin in `plugin_id`, and the downloaded version in `plugin_version_id`.

**Did an admin let Claude reach new sites for a plugin?** Use `claude_plugin_listed_web_request_sites_accepted`, recorded when an admin accepts a plugin version's new sites for the organization. `opened_site_count` says how many sites the change opened.

**Did an administrator overrule a security scan?** Use `claude_plugin_security_scan_override_updated`. It covers allowing a version despite the scan's verdict and also revoking that allowance, with `action` set to `allowed`, `revoked` or `unspecified`.

A request for the two download types:

```
GET /v1/compliance/activities?activity_types[]=claude_plugin_downloaded&activity_types[]=claude_plugin_archive_accessed
```